The owner of a florist chain has one rule for the agent that maintains her seasonal web pages: a human sees any shell command first, and everything else should move without pestering staff. Claude Managed Agents (beta) expresses this with a toolset default plus one override. With the Python SDK:

```python
agent = client.beta.agents.create(
    name="Storefront Agent",
    model="claude-opus-5-6",
    tools=[
        {
            "type": "agent_toolset_20260401",
            "default_config": {"permission_policy": {"type": "auto"}},
            "configs": [
                {"name": "bash", "permission_policy": {"type": "always_ask"}},
            ],
        },
    ],
)
```

The `default_config` puts the built-in agent toolset under `auto`, so the server evaluates those calls and allows, denies or pauses each one. The `configs` entry lifts `bash` out of that default, and every `bash` call waits for approval. The override is what supplies the human checkpoint, because `auto` can allow a call that no person has reviewed.